**The MCP Inspector still fails after a configuration fix**

You corrected the authorization setup of your Model Context Protocol (MCP) server, ran the MCP Inspector again, and saw another failure. The cause can be leftover state, since tokens and client details from earlier runs persist in the Inspector. Throwing that saved state away takes one extra flag on the command line, `--relogin`.